**Call, result and final reply in the Claude LangChain XML agent**

A turn of the LangChain XML agent in the Claude Cookbook tutorial of March 14, 2024 (Python, langchain 0.1.11, `claude-opus-5-5`) has three kinds of message, each marked by its own tags. The model is told to name a tool and its input, to expect the result as an observation, and to wrap its last reply when done:

```xml
<tool></tool><tool_input></tool_input>
<observation></observation>
<final_answer></final_answer>
```

These instructions are written into the prompt that the tutorial downloads from LangChain hub, `hwchase17/xml-agent-convo`.